An organization with zero data retention runs a spreadsheet-formula helper on the Messages API. Its developer wants to read prompts and replies in her monitoring tool, but assumes the arrangement rules that out and starts copying text into her own logs.

She can drop the workaround. OpenTelemetry tracing's Full content mode, which puts model prompts and responses into spans (the steps of a trace), remains available under zero data retention. For Messages API requests, the Claude API keeps exported content in memory only, up to the point of delivering it to the destination. From there, her observability platform stores it under its own access and retention settings.

Claude Managed Agents is a different case. It isn't eligible for zero data retention, and turning on OpenTelemetry leaves its data retention as it was. She enables Full content when adding the destination or configuring the Anthropic SDK.